The same level name does not promise the same calibration on Claude Sonnet 5.5 and Claude Sonnet 5.6. A Messages API request with no level also lands on `medium` with Claude Sonnet 5.6, a step below earlier Sonnet models that have this control. Both differences are grounds to test again after upgrading. On supported platforms the level can also be changed mid-conversation, per message, with the prompt cache kept. The control is effort.